# How to Set Up the Zoom Meeting SDK for Web and Its Signature Server

These steps follow the Zoom plugin's `zoom-meeting-sdk-web` skill. They cover both views of the SDK: Client View (full-page) and Component View (embeddable).

**1. Install from npm, the recommended route.**

```bash
npm install @zoom/meetingsdk --save
```

The import depends on the view:

```javascript
// Client View
import { ZoomMtg } from '@zoom/meetingsdk';

// Component View
import ZoomMtgEmbedded from '@zoom/meetingsdk/embedded';
```

**2. Or load the SDK from the CDN.** Five vendor scripts are required for either view, followed by the script for the chosen view:

```html
<script src="https://source.zoom.us/{VERSION}/lib/vendor/react.min.js"></script>
<script src="https://source.zoom.us/{VERSION}/lib/vendor/react-dom.min.js"></script>
<script src="https://source.zoom.us/{VERSION}/lib/vendor/redux.min.js"></script>
<script src="https://source.zoom.us/{VERSION}/lib/vendor/redux-thunk.min.js"></script>
<script src="https://source.zoom.us/{VERSION}/lib/vendor/lodash.min.js"></script>

<!-- Client View -->
<script src="https://source.zoom.us/zoom-meeting-{VERSION}.min.js"></script>

<!-- OR Component View -->
<script src="https://source.zoom.us/zoom-meeting-embedded-{VERSION}.min.js"></script>
```

`{VERSION}` is a placeholder for the latest version of `@zoom/meetingsdk` listed on npm, such as `3.11.0`.

**3. Run a backend that issues signatures.** Neither view can skip this step, because both require a JWT signature produced by a backend server. The SDK Secret belongs on that server and must never appear in frontend code. Zoom publishes an official auth endpoint sample for the purpose:

```bash
git clone https://github.com/zoom/meetingsdk-auth-endpoint-sample --depth 1
cd meetingsdk-auth-endpoint-sample
cp .env.example .env
# Edit .env with your SDK Key and Secret
npm install && npm run start
```

The copy command creates `.env` from the template `.env.example`. The SDK Key and Secret go into `.env` before the last command installs the dependencies and starts the endpoint. The frontend then passes the signature from this endpoint as the `signature` value when it joins a meeting.